A caterer wants to glance at one page and know how many people are being paid, how much money leaves the bank and whose hours need attention. The default output of the payroll-prep skill in Anthropic's small-business plugin is laid out for that. Claude renders the run sheet as an HTML page in the house style. Headcount, total gross and cash leaving the account appear as stat tiles. Each person has a row, with hours and pay set in tabular-nums, and every flag is marked with a pill attached to the person it belongs to. When Gusto reports blockers, which are conditions that can prevent staging through the connection, they get a panel of their own written in plain English. The caterer reads the three tiles, scans the rows for pills and checks the blocker panel if there is one.